**`model.differential_expression` in scVI**

`differential_expression` is a method on a trained scVI model, the unsupervised model used for batch correction of single-cell RNA-seq data. According to the scRNA-seq integration reference in the scvi-tools skill of Anthropic's bio-research plugin, it provides differential expression (DE) that accounts for batch effects. The `groupby` argument names the annotation that defines the groups, while `group1` and `group2` name the two groups compared. The reference's example contrasts T cells with B cells:

```python
de_results = model.differential_expression(
    groupby="cell_type",
    group1="T cells",
    group2="B cells"
)
```